A coffee roaster's developer is cloning the checklist he used for the machine that lets Claude read roast and inventory data. The list includes running setup and scheduling certificate renewal, and he plans to tick every box on the new machine too.

For an added Docker Compose host on a Claude Enterprise MCP tunnel, two of those boxes must stay empty: don't run setup there, and don't schedule renewal there. An added host uses the server certificate and certificate authority (CA) of the first host, the one set up first, and when setup issues that certificate only the first host renews it. What does carry over is the Docker Compose prerequisites. The new machine must meet them, including its own IP allowlist entry and its outbound connections. It runs one tunnel client, out of at most three across all installs.